# Worked example: two mentions in one thread

Consider the Slack × Claude Managed Agents bridge from `managed-agents/slack` in anthropics/claude-quickstarts, which forwards Slack @mentions to a Claude Managed Agents session and posts the answer in-thread.

**First mention.** A user types `@your-bot hello` in a channel. Slack sends the event to `/slack/events`, and the bridge verifies the signature, dedupes on `event_id`, starts the session without awaiting it and returns 204. The call behind this is `sessions.create`, with routing details attached:

```
metadata: {slack_channel, slack_thread_ts, slack_team}
```

**A retry.** Slack resends any event that gets no 2xx within 3 seconds, keeping the same `event_id`. The bridge catches such repeats with its `seenEventIds` Sets, which live in memory. For a production setup with more than one instance, the quickstart's `skill.md` advises replacing those Sets with Redis or a database.

**Second mention.** The user @mentions the bot again in the same thread with a follow-up question. As the quickstart ships, every @mention gets a fresh session, so the agent carries no memory from one turn to the next and does not recall the first exchange.

**The change for threaded conversations.** `skill.md` describes the fix in two parts:

1. Cache a `thread_ts → session_id` mapping, where `thread_ts` is the thread value in Slack's payload and `session_id` identifies the Managed Agents session.
2. Deliver follow-ups with `sessions.events.send` instead of `sessions.create`.

With that cache in place, the first mention creates a session and records its ID against the thread. The second mention finds that ID and sends its text to the existing session.